The quality metrics table in the bio-research plugin's nf-core/atacseq 2.1.2 reference (anthropics/knowledge-work-plugins) grades three read-level measures of ATAC-seq data as good, acceptable or poor. Mapped reads are good above 80%, acceptable at 60-80% and poor below 60%. Mitochondrial reads are good below 20%, acceptable at 20-40% and poor above 40%. Duplicates are good below 30%, acceptable at 30-50% and poor above 50%.